**"Command not appearing in /help": plugin-dev's debugging steps**

The plugin-dev command-development testing guide (anthropics/claude-plugins-official) lists "Command not appearing in /help" among common issues with Claude Code slash commands. It gives four steps: confirm the command file's location, set its permissions, look at the first 20 lines for syntax problems, and restart Claude Code in debug mode. `my-command.md` is the example command file.

```bash
ls -la .claude/commands/my-command.md
chmod 644 .claude/commands/my-command.md
head -n 20 .claude/commands/my-command.md
claude --debug
```